**What do the effort levels actually do to thinking?**

*`low`, `medium`, `high`, `xhigh`, `max`: how do they differ?*

Under adaptive thinking on the Claude API, Claude decides per request whether to think, and the effort level shifts how readily and how deeply it does:

- `low` keeps thinking to a minimum and skips it where speed matters most.
- `medium` gives a moderate amount, and routine questions may get none.
- `high` brings thinking to most requests that gain from it, with depth on complex ones.
- `xhigh` goes beyond `high` in both readiness and depth, for long exploration.
- `max` is the most ready and the deepest, and `max_tokens` is the only limit on its length.

None of the five levels guarantees that a response includes a thinking block.